Mei has spent years checking incoming data for an online furniture shop. Now she is connecting a Python function to Claude on Amazon Bedrock and assumes she must learn a special AI-only format to describe it, then type it all out by hand.

The format is JSON Schema, and it is not just an LLM concept. It is commonly used for data validation across many programming contexts, so Mei may well have met it in her earlier work. In Claude tool use, the schema describes a tool function, the code executed when Claude needs additional information, and helps Claude understand what arguments that function requires.

Plenty of online tools can help generate schemas. Whichever way she produces hers, Mei should make sure it explains what the tool does, when to use it and what it returns, with detailed descriptions for the parameters.